Over a weekend, Wei built a demo for a job board. It pastes the company's posting guidelines into a prompt, adds the job ad, and asks a language model to approve or reject it. His manager wants to ship it on Monday.

Anthropic's "Content policy enforcement with Claude" cookbook calls this design a fine prototype, and says that at production volume it runs into all three constraints on review: consistency, explainability and safe change.

The same content can get different verdicts on different runs. A rejection's explanation is whatever prose the model happened to generate, which no reviewer can check line by line. A policy change is just a prompt edit, so there is nothing to review, diff or roll back, and every past decision was made under a prompt version that nobody recorded.